A developer at a sports analytics company wants to run match summaries on a Claude model through Microsoft Foundry. The model is one of Anthropic's Covered Models, the group that requires 30-day data retention unless a customer qualifies for zero data retention. His company accepts the 30 days. He found instructions for setting this up in the Claude Console and has started following them.

Those steps are the wrong ones for his setup. To use Covered Models on Microsoft Foundry with 30-day retention, he follows the support article titled "Data retention practices for Covered Models" and skips the Claude Console steps. The article is at https://support.claude.com/en/articles/15425996-data-retention-practices-for-covered-models.

The split matches how retention works on Foundry generally. A Claude Console organization's data retention settings don't apply to Foundry calls, for which Anthropic configures retention per Azure subscription.